**Q: Any limits on code comments in anthropic-sdk-java?**

Two, according to the REVIEW.md file that holds review instructions for the Anthropic SDK for Java repository. Reviewers report as Important a comment that restates the code, and a comment that runs past three lines on a symbol that is not public. The length limit is tied to visibility: a four-line comment on a non-public symbol is flagged, while the three-line limit as written doesn't reach public symbols. The rule against restating the code has no such condition, so a comment that only repeats what the code says is reported whether it is short or long.